An IT administrator at an architecture firm watches staff connect more and more Model Context Protocol (MCP) servers to their assistants. He tracks who may use what in a spreadsheet and would rather decide it in the company sign-in system that already holds everyone's accounts.

Enterprise-Managed Authorization is the official MCP extension for this. It provides centralized access control via an enterprise identity provider (IdP), and its identifier is `io.modelcontextprotocol/enterprise-managed-authorization`. The extension is opt-in, so it applies only where both the MCP client and the MCP server declare it in the `extensions` field of their capabilities. He looks up the firm's clients in the community-maintained MCP Extension Support Matrix. Because support for auth extensions is tracked separately from the core MCP authorization features, he also checks the extension's specification and the `ext-auth` repository for the latest implementation status.